**Audit trail for Inference hooks exclusions**

*Someone removed a role from our exclusion list. Logged anywhere?*

Yes, in your organization's Activity Feed. For Inference hooks in Claude Enterprise, which route requests to your AI security server for a verdict, edits to the list of excluded roles appear as role permission changes. Look for these two activity names:

```
rbac_role_permission_added
rbac_role_permission_removed
```

Neither name mentions Inference hooks, so search the feed for role permission changes when you trace an exclusion edit.

The feed covers the related controls as well. A change to the **Inspect** setting, which chooses between **Everyone except excluded roles** and **Only selected roles**, is recorded there, and so is a change to which roles are inspected.